**"Bring what you can" and "Start fresh"**

"Bring what you can" and "Start fresh" are the two options offered when a Claude Enterprise admin claims a company's email domain. A choice is needed because personal Claude accounts on a claimed domain can't coexist with the Enterprise workspace. Neither option is reversible. Data transferred to the organization's workspace can't be moved back to a personal account, and Start fresh can't be undone either. Organizations with HIPAA readiness or customer-managed encryption keys (CMEK) turned on offer only Start fresh.